A bootcamp student named Aiko is reading Anthropic's archived riv2025-long-horizon-coding-agent-demo repository, which builds full-stack applications from GitHub issues. She wants to know what the agent produces first on a new project, and with which tools.

The agent build order in `prompts/BUILD_PLAN_TEMPLATE.md` answers this in its first line:

```
Phase 1: Shared types + Frontend scaffold (React + Vite + Tailwind)
```

Phase 1 has two outputs. One is the shared types, which in the template's monorepo layout belong in `shared/`, described as the source of truth for the API contract that frontend and backend both use. The other is a frontend scaffold, an initial client application using React as the framework, Vite as the build tool and Tailwind for styling. A React + Vite frontend is what the repository's existing pipeline natively supports. CDK infrastructure and Lambda handlers come afterwards, in Phases 2a and 2b.